**Q: Every Agent Sandbox object on our GKE cluster is now re-stored as `v1beta1`. Kubernetes clears `v1alpha1` from the CRDs' stored versions on its own, doesn't it?**

It never does. A cluster administrator has to run this once, because it changes the whole cluster:

```sh
for type in sandboxes.agents.x-k8s.io sandboxclaims.extensions.agents.x-k8s.io sandboxtemplates.extensions.agents.x-k8s.io sandboxwarmpools.extensions.agents.x-k8s.io; do
  kubectl patch crd "$type" --subresource=status --type=merge -p '{"status":{"storedVersions":["v1beta1"]}}'
done
```

Each of the four resource types records the versions its objects have been stored as. While a type records `v1alpha1`, GKE 1.37.2-gke.1325000 cannot update it, and the cluster refuses every new Claude Managed Agents sandbox.

Kubernetes accepts this patch without checking how objects are stored. Run it only after the empty patch on every object ends in `patched (no change)` and any refused patch is fixed.